Last week a hotel concierge bot on Claude Opus 5.5 deleted an old turn in a test chat and the request went through. Its developer concluded that history edits are harmless on this account.

One result can't support that. The preserved-thinking check fails a replayed `thinking` block when the conversation before it has changed. On Claude Fable 5.1, Claude Opus 5.5, Claude Sonnet 5.5 and Claude Haiku 5.5, with the `prefix_mismatch_behavior` field unset, a request that fails the check might or might not get a 400, and the outcome promises nothing about later requests.

Amazon Bedrock and Google Cloud Vertex AI add a date: the 400 applies to accounts and projects that first used Claude there on or after August 31, 2026. Earlier ones might or might not get it. The developer should make the history append-only, set the field, or handle both outcomes.